**Adding host name and host id to Claude Code's OpenTelemetry data**

By default, the option that puts `host.name` and `host.id` into Claude Code's OpenTelemetry resource attributes is turned off. A team that wants those two attributes present has to opt in. The switch for doing so is `OTEL_RESOURCE_INCLUDE_HOST`, which arrived with Claude Code 2.1.326 on November 16, 2026.